**Is there a working computer use example to start from?**

*I want to read real code before writing my own Claude desktop agent.*

Look at `computer-use-demo` in the `anthropics/claude-quickstarts` repository on GitHub. It is the computer use reference implementation, a complete example that works end to end. You get four pieces:

- A containerized environment suited to computer use, defined in a Dockerfile.
- Implementations of the computer use tools, under `computer_use_demo/tools`.
- An agent loop in `computer_use_demo/loop.py`, which calls the Claude API and runs the tools Claude requests.
- A web interface covering the container, the loop and the tools.

The address is https://github.com/anthropics/claude-quickstarts/tree/main/computer-use-demo.